`id`, `display_name` and `rating` are the three values that the Compliance API's Security posture results endpoint gives for each control it lists. A control is one recommended security setting or practice. The `id` identifies the control, `display_name` is its display name, and `rating` carries its result. There are four possible ratings: `passed`, `failed`, `not_attested` (a manual control with no attestation in effect) and `descriptive` (not rated). The response leaves out some controls, so these fields appear only for those it lists.